**Q: If I pay for Anthropic shares and the board never signed off, what do I actually own?**

As far as Anthropic is concerned, you would not be a stockholder. When someone purports to sell Anthropic shares without proper approval from Anthropic's Board of Directors, the transaction is invalid. Anthropic would not recognize you, the purported buyer, as one of its stockholders, and you would hold no stockholder rights. This follows from the transfer restrictions in Anthropic's bylaws, which make unapproved sales of its preferred or common stock void and keep them off the company's books and records. If you are weighing such a purchase, Anthropic strongly encourages getting independent legal and financial advice first, since this answer is only general information.